Strict tool use, enabled by marking a tool `strict: true`, allows up to 256 strict tools per request on Claude Sonnet 5.6. Claude 5.5 and earlier models cap the count at 20. The limits on optional parameters and union-type parameters also don't apply to Claude Sonnet 5.6. Only the complexity limits have loosened: the other JSON Schema limitations for structured outputs and strict tools remain in force.